Staying coherent over hundreds of tool calls and multi-step workflows is the goal behind one long context use case that Anthropic described on August 12, 2025. By Anthropic's account, a developer can supply full API documentation, the definitions of the tools and the history of interactions, and the agent keeps its coherence. Anthropic called these context-aware agents, built on Claude Sonnet 4's 1 million token context window.